A consultant who builds database-migration assistants prefers Fable models and is filling in a deployment chart for several clients. Migrations take hundreds of turns, so each deployment must condense completed steps while keeping Claude's reasoning on the step in progress.

Compaction and preserved thinking (beta, Messages API, header `compact-2026-09-04`) fits: the API summarizes older messages, and thinking in the kept turns can remain valid. The two Fable models are listed as follows:

| Platform | Claude Fable 5.1 | Claude Fable 5.2 |
| --- | --- | --- |
| Claude API | Yes | Yes |
| Claude Models on Google Cloud (Google managed) | Yes | Yes |
| Microsoft Foundry (hosted on Anthropic) | Yes | Yes |
| Claude Platform on AWS | Yes | Yes |
| Amazon Bedrock | Yes | No |
| Microsoft Foundry (hosted on Azure) | No | No |

Amazon Bedrock clients therefore get Claude Fable 5.1, and clients on Azure-hosted Foundry need a model from another family.